`CLAUDE_CODE_DISABLE_BG_SHELL_PRESSURE_REAP` is the environment variable that switches off memory-pressure reaping in Claude Code. The reaping, added in version 2.1.193 (June 25, 2026), is automatic and applies to background shell commands that are idle. Giving the variable the value `1` disables it:

```
CLAUDE_CODE_DISABLE_BG_SHELL_PRESSURE_REAP=1
```